**I assumed the order skill in Chatway's Claude plugin only helps when the customer supplies an order number and tracking exists. True?**

That assumption is mistaken. The `chatway-shopify-orders` skill in the Shopify Customer Support by Chatway plugin lists both a missing order number and missing tracking among the situations it is for. It handles Shopify order, shipping and refund questions in Chatway, and its other stated uses include "Where is my order?" conversations, unfulfilled orders and partial shipments. Keep in mind the limit that the listing sets for the whole plugin: it works with Chatway conversations and does not have direct access to live orders.